A freelance developer is building a language-practice site where two learners talk face to face in the browser. The video never appears, and no error explains why.

In the Zoom Video SDK for Web, this silent failure comes from calling `getMediaStream()` before `join()` has completed, according to the Video SDK web reference in the partner-built Zoom plugin (anthropics/knowledge-work-plugins). `getMediaStream()` returns the stream object used to start video and audio, and it only works after the session has been joined. The fix is to follow the SDK lifecycle order exactly: create the client, initialize it, await `join()`, and only then get the stream.

```javascript
import ZoomVideo from '@zoom/videosdk';

const client = ZoomVideo.createClient();
await client.init('en-US', 'Global', { patchJsMedia: true });
await client.join(topic, signature, userName, password);

// CRITICAL: getMediaStream() ONLY works AFTER join()
const stream = client.getMediaStream();
await stream.startVideo();
await stream.startAudio();
```